After a plugin version fails the security scan in Anthropic's directory, the developer may be told what kind of problem was found. The developer portal displays the finding's category, but only in cases where the scan recorded a category. The security scan is part of every scan of a submitted plugin. One category that can appear is **Sends data to an undisclosed destination**.